Static assets and configuration files that have no effect on performance are not worth analyzing during optimization of a large codebase. Anthropic's advice is to focus on critical paths by starting its terminal tool within directories like `api/` and `core/`. That tool, Claude Code, is also said to spot inefficiencies that recur and to propose connection pooling, strategic caching or optimized database query patterns that deal with several bottlenecks at once. The guidance is from "Optimize code performance quickly," October 6, 2025.